**Finding the specific error code in a failed usage request**

A client that needs to recognize the `cmek_key_disabled` error from the Claude API's beta token usage endpoint (`GET /v1/organizations/analytics/usage`, named Get Token Usage By Dimension) reads it from the response body. The HTTP status gives only 400. The code sits three levels deep: inside the `error` object, within `details`, under the key `error_code`. Written as one path, that location is `error.details.error_code`.